A travel-booking company has several assistants on different Claude models, and all of them trim old messages from their history. None has failed so far, and the team wants to know why Claude Opus 5.6 would be any different.

Claude Opus 5.6 runs a prefix check: when a thinking block comes back, the API confirms that the `system` prompt, `tools` and messages before it haven't changed, and by default a failure returns a 400 error. A clean record means different things on different models:

- On Claude Opus 5, 4.8, 4.7, 4.6, 4.5, 4.1 and Claude Sonnet 5, the check doesn't run.
- On Claude Opus 5.5 and Claude Sonnet 5.5, the same edited request might return no error.
- Claude Sonnet 5.6 already follows the same rule as Claude Opus 5.6.

For a Claude Sonnet 5.6 assistant, earlier turns also have to stay unchanged when a conversation switches models.